# Decision guide: running a batch of Claude tool calls

A Claude API response can contain several `tool_use` blocks, each one a request to run a tool. These questions settle how an application should execute them.

**Do you need direct control over execution?** If not, use the SDK Tool Runner, which handles responses with multiple tool calls and formats the results for you. It fits most applications. Write the handling by hand when you need custom batching, ordering, or error handling.

**Are the calls member tool calls of the computer use tool or the browser use tool?** Several of these in one turn form a batch action, and the rule is fixed. Execute them one at a time in the order given, and halt at the first failure. For the calls you skip, return the exact text that the tool in question defines.

**Are the calls independent and read-only?** Running them together is usually safe and cuts latency. Since the API prescribes no order in the general case, `Promise.all` or `asyncio.gather` is allowed.

**Do the calls change something, share state, or depend on order?** Sequential execution might serve better. A mixed batch can use both strategies, for example concurrent reads and sequential writes.

**Is a custom tool slow?** Consider async tools, an optional feature built for that case. The call still gets a `tool_result` block in the next user message, but the block can carry `status: "running"`, and the real output follows in later messages.

| Situation | Approach |
|---|---|
| No special control needed | SDK Tool Runner |
| Computer use or browser use batch | In order, stop at first failure |
| Independent reads | Usually concurrent |
| Side effects or shared state | Consider sequential |
| Slow custom tool | Optionally async tools |